Vital Care Finder, a plugin in the Claude marketplace that finds and compares US doctors, gives users three ways to follow up on a provider that turns up in a search. They can open that provider's profile, see practice locations plotted on a map, and place a call directly to the practice. The plugin does not book appointments itself.